# Code review: adding `deploy-tools` to a synced plugin marketplace

**Context.** This repository is synced to an Enterprise organization through **Organization settings** on claude.ai. Organization sync requires it to be a plugin marketplace, meaning it has a `.claude-plugin/marketplace.json` file that lists the plugins and where each one is located. The pull request adds these paths:

```text
plugins/deploy-tools/
plugins/deploy-tools/bin/release
```

It also lists the plugin by its bare name, `deploy-tools`, under `metadata.pluginRoot`.

**Comment 1: write out the path.** On Team and Enterprise plans, organization sync rejects a bare name under `metadata.pluginRoot` as an unsupported source. It accepts sources of type `github`, `url`, or `git-subdir`, or a relative path beginning with `./`. Since the plugin is committed at `plugins/deploy-tools`, use this entry:

```json
{
  "name": "deploy-tools",
  "source": "./plugins/deploy-tools"
}
```

**Comment 2: remove the `bin/` directory.** The plugin has `bin/` at its top level. By default, claude.ai rejects such a plugin, and the error message begins `Plugin contains a top-level bin/ directory`. If this merges, the other plugins in the marketplace will still sync, but `deploy-tools` won't. Uploading it directly to **Plugins & skills** or **Plugins** in **Organization settings** is not a workaround, because the same rule applies to direct uploads.

**Comment 3: move the executable and update references.** Put it in another directory, such as `scripts/`:

```text
plugins/deploy-tools/scripts/release
```

Any skill, hook, or MCP server config in the plugin that calls it should follow the pattern `${CLAUDE_PLUGIN_ROOT}/scripts/<name>`, which here is `${CLAUDE_PLUGIN_ROOT}/scripts/release`.

**Verdict:** changes requested.